**Claude Code is already in a container. Can I also turn on its Bash sandbox in there? I tried and got `Can't mount proc on /newroot/proc`.**

You can combine them. The built-in Bash sandbox, which restricts the filesystem and network access of Bash, PowerShell, and Monitor tool commands, can be layered inside a container to add per-command restrictions.

The catch is unprivileged containers. In those, the nested sandbox needs the `enableWeakerNestedSandbox` setting, and Claude Code's sandboxing guidance explains that setting under the very error you saw, `Can't mount proc on /newroot/proc`. To open the sandbox panel and choose a mode, run `/sandbox` inside Claude Code.